An IT administrator at a logistics firm sees colleagues using Claude inside spreadsheets, slide decks, documents and email. She wants to know whether she can get transcripts of those conversations programmatically, and whether that capability has reached general availability.

It has. Anthropic's Claude changelog announced that Compliance API transcripts of Microsoft 365 sessions are generally available. The part of the Compliance API involved is its local session endpoints, which became generally available for Claude for Microsoft 365 sessions in four applications: Excel, PowerPoint, Word, and Outlook. Those four match the spreadsheets, slides, documents and email she had in mind.

To obtain the transcripts, she would use the local session endpoints. She should also note that the changelog lists this release under the Enterprise account type.